**Q: Zoom plugin, Unreal Meeting SDK reference: it's only about Blueprint, right?**

No. The file `references/unreal.md`, in the Meeting SDK skill of the Zoom plugin for Claude (in Anthropic's `knowledge-work-plugins` repository), names both a C++ wrapper and a Blueprint wrapper for using the Zoom Meeting SDK with Unreal. It lists three common question patterns:

1. "Which methods are available in C++ wrapper vs Blueprint wrapper?"
2. "Why does wrapper behavior differ from native platform SDK docs?"
3. "How do I validate wrapper version compatibility with Unreal Engine version?"

Only the first mentions Blueprint, and it does so in comparison with C++. The second concerns differences between the wrapper's behavior and the native platform SDK documentation, and the third concerns checking a wrapper version against an Unreal Engine version.